**Smaller requests are not automatic caching**

Uploading fewer messages per turn to the Claude Messages API might look like a discount or a built-in cache. With the beta `thread` field it is neither. Prices and rate limits are the same as for requests sent without it, and a developer who wants prompt caching must still decide where the cache breakpoints go. The feature, message threads, stores the conversation briefly on the server; some caching limits differ under it, but breakpoint placement remains the application's job.